**Making a failed endpoint stop the action in Claude Code**

When the endpoint behind a Claude Code HTTP hook answers with a non-2xx status or the request doesn't succeed, the usual result is a non-blocking error while the action goes ahead. The exception is a hook whose failure blocks the action. An error status is therefore not the way to reject a tool call: a deliberate block needs a 2xx response whose body holds the right `hookSpecificOutput` fields. To have endpoint failures block as well, give the hook the setting `onFailure: "block"`.